**Checking my offsets for `SDL_UpdateYUVTexture` with a Zoom video frame: U starts after `width * height` bytes, V at five quarters of that, and both use half the width as pitch. Does that match the Zoom plugin's GTK example?**

It matches. The GTK example in the Zoom plugin (anthropics/knowledge-work-plugins) treats the buffer as three planes, each with its own pitch value. The Y plane begins at `yuvData` with pitch `width`. The U plane begins at `yuvData + width * height` and the V plane at `yuvData + width * height * 5/4`, and each of those has pitch `width / 2`:

```cpp
SDL_UpdateYUVTexture(m_texture, nullptr,
    yuvData,                           // Y plane
    width,                             // Y pitch
    yuvData + width * height,          // U plane
    width / 2,                         // U pitch
    yuvData + width * height * 5/4,    // V plane
    width / 2);                        // V pitch
```